A missing workspace header on API-key requests from a C# Claude API client has a simple explanation when the code relied on a variable alone. Anthropic's C# SDK can send `anthropic-workspace-id` when it appears in `ExtraHeaders`, set on `ClientOptions` or applied to a copy with `WithOptions`. Under API key authentication, no header comes from `ANTHROPIC_WORKSPACE_ID`.

```csharp
AnthropicClient client = new();

var scoped = client.WithOptions(options => options with
{
    ExtraHeaders = new Dictionary<string, string> { ["anthropic-workspace-id"] = "wrkspc_..." },
});
```